**Objections and replies: shortcuts proposed while building a Claude app eval**

Teams that build an eval (inputs, a runner and a grader) for a Claude-powered app tend to propose the same time-savers. Four of them are answered here.

*"We can read the production logs right now, so let's export them."* Readable today differs from usable in practice. First find out whether a retention policy will require deleting the data and whether it contains personally identifiable information (PII) that cannot be stored in a repo. An eval resting on data that must be discarded cannot be repeated next quarter, which puts it below a synthetic one that can.

*"If either of those applies, real inputs are off the table."* They are not. One route is to commit only the identifiers of the inputs and have the runner fetch each real input when the eval executes. Nothing sensitive is written to disk that way.

*"Then skip all this and invent the cases from the system prompt."* Synthesis draws on the system prompt, tool descriptions, docs and tests, but it should not start cold. Collect three to five real examples and a sentence describing what makes a case hard in the domain, and produce variations of those. Unanchored cases turn out simplistic, and correcting them afterwards takes more effort than writing cases.

*"One of the two models we're comparing already generated answers, so score against those."* Scoring by match to such references rewards copying the model that wrote them. Say so openly, and prefer a rubric (grading against stated criteria) or a pairwise judge (comparing two outputs). Alternatively, have a person verify a sample of those answers before relying on them.